**IRSA for Claude apps gateway on Amazon EKS**

IRSA (IAM Roles for Service Accounts) is how Claude apps gateway obtains Amazon Bedrock credentials on Amazon EKS, where the ECS roles of the Fargate track are not used. It needs an IAM role whose trust policy federates on the cluster's OIDC provider and is scoped to `system:serviceaccount:claude-gateway:gateway`, meaning the `gateway` service account in the `claude-gateway` namespace. The command `eksctl create iamserviceaccount` does three jobs: it creates that role, attaches the policies, and annotates the Kubernetes service account with the role ARN. This arrangement belongs to a working AWS example rather than a supported production deployment.